An engineer at a training company is adding a button that shows the complete transcript of an all-day workshop held in the browser. Before writing the code, he asks whether a very long transcript needs different handling from a short one.

For the Zoom Video SDK for Web, the method in question is `getFullTranscriptionHistory()`. The Zoom plugin's live transcription guide, in Anthropic's knowledge-work-plugins repository, gives a warning under the key point "Handle large histories": `getFullTranscriptionHistory()` may return a Promise. A Promise is JavaScript's placeholder for a result that arrives later, so the value returned may not be the history itself.

The guide says "may", not "always". His code therefore cannot assume that the history is in hand as soon as the call returns; it has to allow for a Promise and wait for it to resolve before displaying the transcript.